Priya maintains an app that already handles Zoom chat messages, and she now has to add support for the company's directory groups. She assumes the permissions start with `team_chat:` like the others, but she cannot find a match under that prefix.

The granular OAuth scopes reference in the partner-built Zoom plugin for Claude (`partner-built/zoom-plugin` in Anthropic's knowledge-work-plugins repository) explains the gap. This reference, taken from Zoom's developer docs, maps each Zoom API endpoint to its scopes, the permission strings an OAuth app uses. IM Groups appear under Team Chat, yet their endpoints use the `contact_group:` prefix. Every IM directory group endpoint is listed twice, once with an `:admin` scope and once with a `:master` scope, and none has an unsuffixed scope. Listing groups, for instance, is `contact_group:read:list_groups:admin` or `contact_group:read:list_groups:master`.